Cowork users who notice suspicious behavior from Claude should report it immediately. The urgency comes from prompt injection attacks, which use instructions planted in content Claude reads to try to redirect its work. Anthropic has implemented safety measures such as model training and content classifiers, but the risk in Cowork is non-zero. On Team and Enterprise plans where Chat and Cowork remain separate options, reporting goes together with three other precautions: monitoring Claude's actions, avoiding access to sensitive files, and limiting browser and web access to trusted sources.